**Q: In the "before" trading code from Anthropic's Code Modernization Playbook, wasn't the risk check the thing causing the bottleneck?**

A: No, the code blames settlement. The playbook's illustrative monolith, `TradingSystemMonolith`, has a single `@Transactional` method named `executeTrade` that mixes four jobs: order validation, risk calculation, order insertion and synchronous settlement. The risk step is embedded in the order flow and compares VaR with the account limit:

```java
if (risk.getVaR() > getAccountLimit(request.getAccountId())) {
  return TradeResult.rejected("Risk limit exceeded");
}
```

The comment about bottlenecks, however, sits on the settlement call that runs after the order is inserted:

```java
// Synchronous settlement causing bottlenecks
Settlement settlement = settlementProcessor.process(order);
```